`~/.claude.json` is the global config file, and the Claude Agent SDK reads it with any value of `settingSources` (`setting_sources` in Python). Setting `CLAUDE_CONFIG_DIR` in `env` relocates it. The MCP servers defined in the file are handled differently from the file itself: user-scope servers load when the `"user"` source is included, and local-scope servers load when the `"local"` source is included.

```python
from claude_agent_sdk import ClaudeAgentOptions

# Loads both user-scope and local-scope MCP servers from ~/.claude.json
options = ClaudeAgentOptions(setting_sources=["user", "local"])
```